**I figured that whenever we get Claude through a cloud vendor like Microsoft or AWS, the vendor processes our data and Anthropic is out of the picture. Correct?**

That holds for some offerings only. Anthropic is the data processor on four platforms, and three of them carry a cloud vendor's name:

- the Claude API (`api.anthropic.com`)
- Claude Platform on AWS
- Claude Models on Google Cloud (Anthropic managed)
- Claude in Microsoft Foundry

So a team on Microsoft Foundry or Claude Platform on AWS has Anthropic as its data processor. The cloud provider takes that role on Amazon Bedrock and on Claude Models on Google Cloud (Google managed). The specific offering decides the answer, rather than the vendor's name.